During rehearsal for a charity trivia night, Owen notices that the animated scenes in his Zoom app stutter. His code redraws several background pictures while the contestants move between positions.

The Immersive Experiences guide in the Zoom plugin for Claude, in Anthropic's `knowledge-work-plugins` repository, lists performance considerations for the Zoom Layers API, the API behind custom meeting video layouts. Three of them apply to Owen's case. The guide advises pre-rendering backgrounds to a single canvas image. It advises minimizing calls to `drawImage`, the method that draws the background, during animations. It also recommends `requestAnimationFrame` for smooth transitions.

Following that advice, Owen combines his background pictures into one canvas image ahead of time, cuts the `drawImage` calls that run while contestants are moving, and drives the transitions with `requestAnimationFrame`.